**Diagnosing a rejected request after a desktop capture**

When a desktop agent's request fails right after a screen capture, the image size is worth checking first. The Claude API refuses an image that goes over the model's limits, and no automatic downscaling happens on the client side to prevent it. The fix belongs in your own code, which has to keep images within bounds. This is a known limitation of the computer toolset, in beta in the Python and TypeScript SDKs: the SDK does not resize its images.